# How to fetch every telemetry destination in a Claude API organization

The Claude API's beta endpoint `GET /v1/organizations/telemetry_destinations` lists an organization's telemetry destinations (its OpenTelemetry export destinations), starting with the most recently created. Results come in pages, so a complete inventory may take several requests.

**Step 1: request the first page.** Send no `page` parameter. This is the basic curl call, with the API key passed as a bearer token:

```bash
curl https://api.anthropic.com/v1/organizations/telemetry_destinations \
    -H 'anthropic-version: 2026-10-21' \
    -H "Authorization: Bearer $ANTHROPIC_API_KEY"
```

**Step 2: choose a page size.** Without the optional `limit` query parameter, each page holds 20 destinations. Any value from 1 to 1,000 is allowed, and a larger value means fewer round trips.

**Step 3: read the two response fields.** The destinations are in `data`, an array of BetaTelemetryDestination objects ordered newest first. The cursor is in `next_page`, which is a string or null.

**Step 4: continue while there is a cursor.** When `next_page` is a string, send it back as the `page` query parameter. Here `$NEXT_PAGE` holds the value from the previous response:

```bash
curl -G https://api.anthropic.com/v1/organizations/telemetry_destinations \
    -d 'limit=1000' \
    --data-urlencode "page=$NEXT_PAGE" \
    -H 'anthropic-version: 2026-10-21' \
    -H "Authorization: Bearer $ANTHROPIC_API_KEY"
```

The cursor is opaque. It isn't a page number, so pass along exactly what the API returned instead of building or parsing the value.

**Step 5: stop at null.** The last page is the one whose `next_page` is null. An organization with 45 destinations needs three requests at the default page size (20, 20 and 5).